**`pushMessage()`, `closeInput()` and `userMessages()` in the TypeScript Agent SDK**

These three functions, which you write yourself, form a queue that connects a chat interface to a streaming-input session in the TypeScript Claude Agent SDK. Streaming input keeps a session open so that it can receive more than one message. The interface's input handler calls `pushMessage()` for each message the user sends, and calls `closeInput()` when the user closes the chat. `userMessages()` is the async generator that you pass as the `prompt` of `query()`:

```typescript
import { query } from "@anthropic-ai/claude-agent-sdk";

for await (const message of query({ prompt: userMessages() })) {
  if (message.type === "result") {
    console.log(message.subtype);
  }
}
```